The conditions for kept thinking govern whether thinking blocks survive as valid content in keep-tail compaction, a Claude Messages API beta where older turns are summarized and recent turns are resent unchanged, thinking blocks included. They matter when an application sends thinking blocks back on a model with preserved thinking. The thinking in the resent turns is valid for as long as those conditions hold and no longer. One condition restricts the cut, the position that separates the summarized messages from the kept ones.